**I administer Claude Desktop on third-party (3P) for our organization, and people are asking for OneNote. What do I have to do, and is there anything to finish first?**

There is one prerequisite: every computer in the organization must have version 19.9903.0 of the Claude desktop app. After that is true, you turn on OneNote by adding its new permissions to the scope setting of the built-in Microsoft 365 connector. Scope is the setting through which admins choose which of the connector's additions users can use. Keep to that order, with the app version on all computers first and the permissions second. OneNote support for Claude Desktop on third-party (3P), which sends model inference through a provider the organization configures, was announced in the Claude changelog on Dec 10, 2026.